**The content-addressed journal in the orchestration-mode example**

The journal is a local JSON file that makes the subagent fan-out idempotent in Anthropic's Python orchestration-mode example for the Claude API. Content-addressed means that each result is keyed by the SHA-256 hash of its prompt. The key is looked up before a subagent is dispatched, and a recorded result is returned if one exists. Rerunning after an interruption therefore recomputes only unfinished subtasks, which matters because restarting dozens of subagents from the beginning is expensive.

```python
key = hashlib.sha256(prompt.encode()).hexdigest()
cached = _load_journal().get(key)  # _load_journal reads the JSON file
if cached is not None:
    return cached
```